**Which login do I need before Terraform can build our pipeline's identity?** I administer our Anthropic organization and want the service account, issuer, and rule created from HCL, not by hand.

Sign in at a terminal with the organization admin scope:

```
ant auth login --profile admin --scope org:admin
```

With that login, one apply at a terminal can create the pipeline's service account, federation issuer, and federation rule on the Claude API. The command has a side effect to remember: `admin` becomes the active profile and stays active. When the setup is finished, return to your usual profile:

```
ant profile activate default
```

Unset `ANTHROPIC_API_KEY` first if your shell exports it, because that variable wins over a login in the Anthropic Terraform provider's credential lookup order.